A retired carpenter has just taken in his daughter's dog for the week, and the bag of food she left is nearly empty. He dislikes clicking through shopping menus and would prefer to simply say what he is after.

Glovo in Claude, a plugin listed in the Claude marketplace, works from that kind of request. Its listing tells users to "just ask in your own words for what you need," so he can write something like "I need dry food for a medium-sized dog." Pet supplies are among the example categories the listing names. The full set of examples is skincare, gifts, clothes, electronics, pet supplies, supermarkets and flowers. The same everyday phrasing would therefore serve him later in the week if he wanted groceries from a supermarket or a bunch of flowers for his daughter's return.